Git worktrees create separate directories for individual branches, and in Claude Code they provide a way to run parallel Claude sessions. This works because each Claude Code session is tied to a directory. Giving every branch its own worktree directory gives every branch a place for its own session, so several sessions can run side by side.